**Identical request body, different behavior after a model swap**

Changing only the model from Claude Sonnet 4.6 to Claude Sonnet 5 can change what a Claude API call does. If the call never specified a thinking setting, the older model went straight to its reply, whereas the newer one may think first. The cause is a new default: with no `thinking` field present, Claude Sonnet 5 applies adaptive thinking. Those thinking tokens and the visible reply draw on one hard limit, `max_tokens`, so a number picked when only the reply counted deserves another look.